**Comparing the reasons behind hiring-screener's off-limits signals**

The hiring-screener skill in Anthropic's small-business plugin (repository anthropics/knowledge-work-plugins) names twelve kinds of signal that Claude should not score, rank, comment on or let affect candidate order. The stated reasons fall into several groups.

**Proxies.** A proxy is a detail that stands in for another trait. A name stands in for ethnicity, gender and national origin. Address, neighborhood and commute guesses stand in for race and class, and commute is left to the candidate's judgment. School name or prestige stands in for class and money and weakly predicts trade performance.

**Protected traits.** Age, graduation years and "digital native" reads amount directly to age discrimination. Gender, pronouns and photos are protected and irrelevant to the work.

**Signals that say little about ability.** Employer prestige is ignored in favor of the work described: "A big name buys no points and a small shop loses none." Employment gaps may reflect caregiving, illness, immigration or layoffs and prove nothing. "Culture fit," "vibe" and "seems like one of us" are where unexamined preference hides.

**Regulated information.** Current or prior salary perpetuates pay gaps and, the skill says, is unlawful to ask about in many states. Arrest records and convictions unrelated to the role are heavily regulated and belong to the owner's counsel.

**Conditional exclusions.** Resume formatting and typos beyond job relevance, a proxy for schooling, count only if the job requires written output. Accent or ESL (English as a second language) markers in a cover letter are protected and unrelated unless the role is language-specific.